A DevOps specialist is helping a teammate reproduce the automated checks of the Anthropic SDK for Ruby on a workstation, and she needs to know whether all of them run on the same Ruby.

They do not. CONTRIBUTING.md in anthropics/anthropic-sdk-ruby states a Ruby version for each of three jobs in GitHub CI, the repository's continuous integration:

- Tests run on the newest Ruby 3.2 release.
- Linting runs on Ruby 3.4.
- Formatting is checked on Ruby 3.4.9.

Only the formatting check is given as an exact patch version. To match CI, she picks the Ruby version for the job being reproduced. The `./scripts/lint` script also works on the version in `.ruby-version`, the oldest Ruby that the library supports.